Before launch, the lead developer of a real estate listing writer wants to see on a screen that review records for her new workspace are set to go to the company's bucket. The Claude Console has a place to look.

Her workspace runs Enterprise Frontier Safeguards (EFS), which is in beta, on Claude Models on Google Cloud (Anthropic managed). During setup she chose the bucket under **Safety Case and Transcript storage**; Safety Cases are what her team reviews once EFS is on. To verify the choice, she opens the Workspaces page at https://platform.claude.com/settings/workspaces and selects the workspace. Under **Data retention**, the **Cases, transcripts** entry should show her bucket.

This check matters because the objects that test requests put in the bucket are Sealed Safety Data. They say nothing about whether Transcripts or Safety Cases arrive.